**Decision guide: placing and citing a number in the earnings-preview-beta report**

The S&P Global plugin's earnings-preview-beta skill uses report-template.md to lay out a single-company earnings preview. These cases show where a financial figure belongs and how it is cited.

*Is it a consensus figure set against the report's own estimate?* It goes in the page 2 table, whose columns are Metric, Consensus, Our Estimate and y/y Change. Revenue, Diluted EPS, Gross Margin (its change in basis points) and Operating Income have fixed rows. A company-specific KPI such as comp sales, eComm growth or membership revenue takes one of 2-3 extra rows. The table cites Kensho and S&P Capital IQ.

*Is it part of the company's financial history or segment mix?* Use Figures 1-4, all credited to S&P Capital IQ: Quarterly Revenue & Diluted EPS, Margin Trends for gross and operating %, Revenue Growth y/y (%), or the Business Segment Revenue table with latest-quarter revenue in $M, % of total and y/y change.

*Was it retrieved directly?* Its appendix row names S&P Capital IQ and gives the exact call, with line items such as `revenue`, `diluted_eps` and `gross_profit`:

```
get_financial_line_item_from_identifiers(identifier='[TICKER]', line_item='diluted_eps', period_type='quarterly', period='[Q# FY####]')
```

*Was it computed?* The row prints the formula, hyperlinks every input to its own reference entry, and is labeled "S&P Capital IQ (calculated)". Gross margin is gross profit over revenue. Year-over-year revenue growth is the gap between the two quarters' revenue divided by the comparison quarter's revenue.